Kofi, a freelance web developer, keeps a local proxy on his laptop and has its address in `HTTPS_PROXY`. After a reboot, Claude Code could not read an artifact. The "proxy refused the connection" message had no number such as 407 or 403, and the words `unreadable reply` stood where the status normally goes.

Claude Code shows `unreadable reply`, or other text ending in `readable reply`, when the server at the proxy address answered without an HTTP status line. Claude Code had sent a `CONNECT` request for a tunnel to `*.frame.claudeusercontent.com`, the host for artifact content, and got back no status to report. Kofi has two things to verify: that the address in his proxy variable really belongs to an HTTP proxy, and that the proxy is running.